**Questions a new on-call engineer asks about Claude Managed Agents spans**

*Why does each request show up twice with the same name?*
With both SDK tracing and API tracing set up for OpenTelemetry, two parties report it. The Anthropic SDK in the application emits a span of kind CLIENT, for example `anthropic.sessions.events.send`. The Claude API emits a SERVER span with the identical name as its child. Without SDK tracing, the client spans don't exist.

*A child span outlasts its parent. Is that a bug?*
No. Every Sessions API request gets a span, and every agent turn gets an `anthropic.session.turn` span. When a request starts a turn, the turn is that request span's child, and it can keep running after the request's server span has ended.

*Why did one user message produce two turns, one after the other?*
Check the first turn's stop reason. If the model asks to use a custom tool, say `list_issues`, the turn ends with `requires_action`. The SDK's session tool runner runs the tool, which shows as `anthropic.custom_tool_use list_issues`, and then calls `sessions.events.send` with the result. That second request starts a fresh turn span. The custom tool span is emitted by the SDK, not the API.

*How do I see what a tool was given and what came back?*
Open the tool span, such as `anthropic.tool_use bash`. Read `gen_ai.tool.call.arguments` for the arguments and `anthropic.tool_result.content` for the result. Both need the Full content mode, because the default Metadata only mode leaves content out. When content passes the size limit, tool spans drop blocks from the end of the result.